**Q: I'm an analyst on a U.S. public sector security team, and I'd like to try Claude Mythos 5.2 in GovCloud for vulnerability work. Where do I sign up, and am I the one who does it?**

The application comes from your team's account owner or admin, who applies on behalf of the whole team. It goes through Anthropic's Cyber Verification Program, which Anthropic named as the starting point in its November 30, 2026 announcement of Claude Mythos 5.2 in AWS GovCloud (US). If you hold neither role, ask the person who does. Access is for eligible, verified U.S. public sector security teams, and those teams work with Claude Mythos 5.2 through Amazon Bedrock in AWS GovCloud (US).